**Verifying Claude Managed Agents webhook payloads in Python**

*How should my self-hosted worker's handler check that a delivery is genuine, and where does the exception class come from?*

Call `client.beta.webhooks.unwrap()` on an `anthropic.AsyncAnthropic` client with the decoded raw body and the request headers. Catch `standardwebhooks.WebhookVerificationError` and respond with 401. In this fragment, `raw` is the request body as bytes:

```python
import standardwebhooks

# inside the handler
try:
    event = client.beta.webhooks.unwrap(raw.decode(), headers=headers)
except standardwebhooks.WebhookVerificationError:
    return {"error": "signature verification failed"}, 401
```

The `standardwebhooks` package comes with the `anthropic[webhooks]` extra, so install the Python SDK with that extra. The handler host also needs the signing key exported as `ANTHROPIC_WEBHOOK_SIGNING_KEY`. Prebuilt self-hosted workers for Managed Agents are in beta.